A session in Claude Managed Agents stops working for one of four reported reasons. It finished normally, it needs something from the client, it failed terminally, or it reached its spend cap and paused. The `session.status_idle` event tells these apart through `stop_reason.type`: normal completion is `end_turn`, waiting on the client is `requires_action`, the terminal failure is `retries_exhausted`, and the spending pause is `budget_reached`. A dashboard that shows why a session went quiet can map those four strings to its labels.